**Q: Python MCP client. How do I see which prompts the server has?**

Call `list_prompts()` on the client's session and return the `prompts` field of the result. In a client class where `self.session()` returns the active MCP (Model Context Protocol) session, the method is short:

```python
async def list_prompts(self) -> list[types.Prompt]:
    result = await self.session().list_prompts()
    return result.prompts
```

The session call is asynchronous, so it needs `await`. It returns a result object rather than the list itself, which is why the method reads `result.prompts`. What the caller receives is a `list[types.Prompt]` holding the prompts available on the server. The call takes no arguments, because argument values are supplied only later, when you fetch an individual prompt.